The `privacy-legal` plugin in Claude for Legal keeps its configuration, called the practice profile, in a single file:

```
~/.claude/plugins/config/claude-for-legal/privacy-legal/CLAUDE.md
```

This file survives plugin updates. The `cold-start-interview` skill writes it, drawing on the user's interview answers and on the seed documents, which are the team's privacy policy, data processing agreement template and a reference privacy impact assessment.